After a logistics dashboard started sending its Claude Sonnet 4.6 requests with `inference_geo: "us"`, its developer saw the company's reserved capacity run down about ten percent faster for the same traffic. The company holds an existing Priority Tier commitment, the Claude API's prioritized capacity, which is legacy and no longer sold.

The difference comes from US-only inference, which is what `inference_geo: "us"` requests. On Claude 4.6 and later models it is priced at 1.1x, and Priority Tier drawdown mirrors relative pricing. Each input token consumes 1.1 tokens of input capacity, and each output token consumes 1.1 tokens of output capacity. A reply of 1,000 output tokens therefore uses 1,100 tokens of the commitment. The developer should apply the 1.1 factor on both sides when estimating how much US-only traffic fits per minute.